# Questions and answers about trust and scale in Ask Aya

Ask Aya is an AI support tool built on Claude by the National Domestic Workers Alliance (NDWA), the organization that represents nannies, house cleaners, and home care workers. These answers come from NDWA leaders interviewed by Anthropic.

**How many workers did NDWA aim to reach?**
Chief Strategy and Impact Officer Alistair Stephenson put the goal at 10% of the 2.2 million domestic workers in the U.S., brought into Ask Aya in the next 36 months. He called growing toward that figure NDWA's immediate focus at the time of the interview.

**How does Ask Aya treat legal and immigration matters?**
Laura Liibbe, NDWA's senior director of product, said the organization makes sure the tool isn't giving significant input when someone might need an attorney. She added: "On immigration, we've carefully guard-railed what Ask Aya answers and instead refer people to human entities we trust."

**Can the tool inform NDWA's wider advocacy?**
Stephenson said it can, if done safely and responsibly. Ask Aya can help NDWA understand the patterns workers face across the economy, and that understanding can strengthen the organization's campaigns, policy work, and standards-setting. He said this can happen without compromising individual worker privacy.

**What do nonprofits underestimate when they deploy AI?**
Liibbe singled out evaluation. She said there is "so much work to make it verifiably trustworthy," and that evaluating an AI platform's quality can feel like an afterthought when it needs to be central.